How many lookups will a wedding-planning assistant need for "find a free venue and check the forecast"? Its Go developer can't know in advance, and a hard-coded two rounds of calls to Claude feels wrong.

A tool-calling loop in the Anthropic Go SDK has no fixed count. Each pass calls `client.Messages.New`, appends `message.ToParam()`, runs every `anthropic.ToolUseBlock` and gathers the results. A pass that yields no tool results ends the loop.

```go
for {
	message, err := client.Messages.New(context.TODO(), anthropic.MessageNewParams{
		Model:     anthropic.ModelClaudeOpus5_6,
		MaxTokens: 1024,
		Messages:  messages,
		Tools:     tools,
	})
	if err != nil {
		panic(err)
	}

	messages = append(messages, message.ToParam())
	toolResults := []anthropic.ContentBlockParamUnion{}

	for _, block := range message.Content {
		switch variant := block.AsAny().(type) {
		case anthropic.ToolUseBlock:
			output := runTool(block.Name, variant.JSON.Input.Raw())
			toolResults = append(toolResults, anthropic.NewToolResultBlock(block.ID, output, false))
		}
	}
	if len(toolResults) == 0 {
		break
	}
	messages = append(messages, anthropic.NewUserMessage(toolResults...))
}
```

`runTool` is the app's own dispatcher, returning a string. All results from one pass travel back together in a single user message.